**`org_domain_add_initiated`**

`org_domain_add_initiated` is the Claude Compliance API activity type for the start of organization domain verification. `GET /v1/compliance/activities` returns it as an `OrgDomainAddInitiated` object. The object's fields are `type`, `actor`, `id`, `created_at`, `organization_id` and `organization_uuid`. There is no `domain` field in its schema, which sets it apart from `org_domain_verified` and `org_domain_removed`, two related types that both define an optional, nullable `domain`.